Two request dumps sit side by side on an engineer's screen, each thousands of lines long. Her auction-catalog writer stopped getting cheap cache reads from the Claude API, and she is hunting by eye for whatever differs.

Cache diagnostics on Claude Platform does this job: it shows where a request's prefix diverged from the cached one. That location matters because the prompt cache matches byte for byte through tools, then the system prompt, then messages, and everything after the first difference is written again instead of read.

The routine to adopt has two steps. After any cache-invalidating change, such as a new `effort` value, a different thinking configuration or an edited tool definition, confirm that cache reads have not dropped. If they have, use cache diagnostics to find the point of divergence. The same check confirms that the cached prefix survives changes that trim input or context tokens.